Claude Code is included with every seat on the Claude Team plan, which means standard seats as well as premium seats. Anthropic stated this in its January 28, 2026 update to the plan and gave two examples of people who might use it: a developer shipping features and a product manager automating workflows. Inclusion does not depend on which seat type a teammate holds.